A bakery chain's developer wants a Claude agent to read sales spreadsheets, check stock in the chain's own inventory system and produce a weekly ordering report. So far he pastes spreadsheet rows into prompts and copies the result out of the chat text.

Claude Managed Agents covers both the tools and the files. It offers a built-in toolset and also accepts custom tool definitions. The inventory check is specific to the bakery, so it fits a custom tool, and its answers follow the tool result wire format.

File handling involves upload, mount paths, session resources, and listing and downloading session outputs. He uploads the spreadsheets and uses session resources and mount paths to bring them into the session. Afterwards he lists the session outputs and downloads the report. Details are at `https://platform.claude.com/docs/en/managed-agents/tools.md` and `https://platform.claude.com/docs/en/managed-agents/files.md`.